`add_cache_control(messages)` is a Python helper in the Claude Cookbook's session memory compaction recipe (January 2026) that prepares messages for Claude API prompt caching. It locates the last user message, wraps each message's text in a text block inside a content list, and puts `cache_control` on that last user message only, matching the standard API call pattern.

```python
from anthropic.types import MessageParam, TextBlockParam

def add_cache_control(messages: list[dict]) -> list[MessageParam]:
    cached_messages: list[MessageParam] = []
    last_user_idx = None
    for i, msg in enumerate(messages):
        if msg["role"] == "user":
            last_user_idx = i
    for i, msg in enumerate(messages):
        content = msg["content"]
        text = content if isinstance(content, str) else content[0]["text"]
        content_block: TextBlockParam = {"type": "text", "text": text}
        if i == last_user_idx:
            content_block["cache_control"] = {"type": "ephemeral"}
        cached_messages.append({"role": msg["role"], "content": [content_block]})
    return cached_messages
```